`ant auth login` is not used on Claude Models on Google Cloud (Anthropic managed) when you manage telemetry destinations, the OTLP endpoints that receive OpenTelemetry spans. Authentication there uses your Google Cloud credentials, whether you work through the SDK, the `ant` CLI, or HTTP requests. With the CLI, also clear its own credentials, such as `--profile` and `ANTHROPIC_API_KEY`. With HTTP requests, for example from cURL, use the base URL for organization-level routes, which ends in `/claudeOrganization/invoke`.